When a Google Drive integration is enabled for an organization, the Claude Compliance API adds an entry for it to the activity feed at `GET /v1/compliance/activities`. The entry always identifies the integration through `integration_id`, a tagged ID that looks like "claude_sync_source_01HX...". The connected Drive folder appears in `folder_id` only when it is known, so code that reads the feed has to handle a missing or null value there. An `attestations` array may be present as well. The type name of this entry is `claude_gdrive_integration_created`.